Before planning a batch job around very long outputs, check whether the chosen model can reach 300k output tokens. Three Sonnet models can: Claude Sonnet 4.6, Claude Sonnet 5, and Claude Sonnet 5.5. So can Claude Haiku 5.5 and five Opus models, namely Claude Opus 4.6, Claude Opus 4.7, Claude Opus 4.8, Claude Opus 5, and Claude Opus 5.5. For each of them, the longer limit is available on the Message Batches API by way of the `output-300k-2026-03-24` beta header.